Before handing a multi-model workflow to a lead agent, look up the default model that its subagents run on, since subagents can make up a big portion of a session's bill. That check matters when Claude Fable 5.2 is the lead, a planner-and-orchestrator role that worked well for early testers. The benefit on offer is speed, because delegation can move faster through work that parallelizes well.